**We keep getting samey designs out of our AI tool. How did Mutiny get more variety from Claude?**

Mutiny worked on its system prompt together with Anthropic's team. They drew on techniques from Anthropic's frontend design research to steer Claude past its default design patterns and toward more varied, distinctive output. The tipping point came during a weekend of testing. Nikhil Mathew, Mutiny's CTO, said: "It was the highest benchmark we had achieved on our internal design eval." He added that the team was seeing "high-quality outputs, but a much wider range of those outputs as well," which made it "a very valuable part of our product experience."